Mei wants sessions on her team's Claude Code self-hosted runner to work in a particular folder that sits inside the runner's base folder. She also hopes to raise the runner's capacity later.

The option for this is `--repository-folder`, added in 2.1.328 to name the folder that sessions use for a repository at `--capacity 1`. Claude Code 2.1.329 (November 19, 2026) changed it to take most folders in the base folder at `--capacity 1`, so Mei's choice is likely to be accepted there.

Two limits came with the change. With capacity above 1, a `--repository-folder` in the base folder stops start-up, so Mei can't keep that folder and also raise `--capacity`. In addition, a session for another repository that overlaps such a folder is refused. She should pick a folder that no other repository's session will overlap.